**I've built Laravel apps for years. Am I right that Laravel Boost hooks into a project through Artisan, and if so, which parts of my daily work does it cover?**

Yes, that is how it connects. Laravel Boost, a development toolkit MCP server listed as a plugin in the Claude marketplace, integrates directly with your Laravel project through Artisan commands. From there it offers context-aware help for common development workflows. The listing names four: Eloquent database queries, route management, schema migrations, and framework-specific code generation. It introduces them with the word "including", so they are best read as examples of the workflows covered. For a working Laravel developer, that means help with querying data, defining routes, changing the database schema, and producing code specific to the framework.